After a configuration change last week, none of the sessions on Tomasz's game-studio build machines will start. The change added one flag to the start command, `--use-anthropic-git-proxy`, and he wants evidence before blaming it.

Tomasz operates Claude Code self-hosted environments (public beta on Team and Enterprise plans), where a runner is a process inside his network that executes Claude Code cloud sessions. That flag is one way to handle a session's initial clone when all of its repositories are on github.com. When sessions fail to start on a runner that set it, there are two signs to look for in the runner's log. One is this text:

```text
access denied by the git proxy
```

The other is a git error that names an `api.anthropic.com` address containing `/git_proxy/`. Tomasz searches the log for both strings before he changes anything else.